So that a reader can drill down from the digest slide to a deal's profile in S&P Capital IQ, the `transaction_id` returned by `get_rounds_of_funding_from_identifiers` is inserted in place of `<transaction_id>` in the following address:

```
https://www.capitaliq.spglobal.com/web/client?#offering/capitalOfferingProfile?id=<transaction_id>
```

The finished URL is attached to the clickable text "View →" in each row. S&P Global's funding-digest skill puts these links in the Deal Link column of its Top Deals table.